`query()` in the TypeScript Agent SDK resumes a deferred Claude Code tool call, one a `PreToolUse` hook paused with `"defer"`, when that hook is an Agent SDK callback hook. Pass the session ID, the same hooks and `canUseTool` callback as the first time, and no new prompt. This requires TypeScript SDK v0.3.339 or later; the Python SDK needs v0.2.191 or later.

```typescript
import { query } from "@anthropic-ai/claude-agent-sdk";

async function* noPrompt() {}

for await (const message of query({
  prompt: noPrompt(),
  options: { resume: sessionId, hooks, canUseTool }
})) {
  console.log(message);
}
```